**Q: Am I right that lockup expirations and FDA decisions both count as corporate events in the catalyst-calendar skill?**

That's correct. In the anthropics/financial-services repository, the catalyst-calendar skill lists six kinds of corporate event to identify for each company. They are product launches or announcements; FDA approvals and regulatory decisions; contract renewals or expirations; M&A milestones, such as close dates and regulatory approvals; management transitions; and insider trading windows, with lockup expirations named in that entry. So an FDA approval and a lockup expiration sit in the same category as a product launch or a change in management. Corporate events form one of the skill's four categories, next to earnings and financial, industry and macro events.